An esports league runs several workspaces in a Slack Enterprise Grid and shares a match-day channel among them. Its developer builds a "predicted behavior" card from a Python read of that channel:

```python
client = anthropic.Anthropic()

channel = client.beta.organization.claude_tag.slack_channels.retrieve(
    "slch_011CZkZmRt4vNq8sHbYw2KdX",
    include_inherited=True,
)
```

This call belongs to the Claude Tag API, in beta for Claude Enterprise organizations only. With `include_inherited=True` it combines channel, workspace and Slack default settings, where Slack defaults are the organization-wide values set in claude.ai.

For a channel shared across Grid workspaces, the result isn't a guarantee. Claude might use only the Slack defaults there, whatever the API returns. Claude can also be on because it's turned on for the same channel under another workspace. The card should label shared channels as uncertain, and the developer should compare them with the Slack defaults and with the channel's settings under the other workspaces.